`PR Steward is paused on this pull request`, in its general form that doesn't mention the repository's monthly spend limit, has two possible meanings for Claude Code's PR Steward on GitHub. Either usage credits ran out while it was working, or billing setup is unfinished, and the comment says which. Ask an Owner to add usage credits, raise the spend limit, or finish billing setup as the comment describes. PR Steward picks up again at the next push or comment.